**Counting the secrets for an agent that reads Slack, calls an API and edits a repo**

Consider a Claude Managed Agents job that uses the Slack MCP server, calls a service with an API key and works in a mounted GitHub repository. It touches three things that require authentication, and each is handled differently. The mounted repository takes an `authorization_token`. The API key goes in as an `environment_variable` credential. The Slack server, like any declared MCP server, gets a vault credential made with `vaults.credentials.create()`.